Verification Portal questions for Enterprise Frontier Safeguards (EFS, beta on Claude Platform) can appear before the terms are accepted. They ask how your company uses the organization and any other organizations linked to it, and whether each processes protected health information (PHI). The answer about use can take effect immediately. Selecting **Customer use**, meaning that people outside your business use your product or service, ends access that's only for internal use and can block some requests. Going back to **Internal use**, where only your team uses Claude, isn't something you can do yourself; contact Anthropic support.